Yuki builds a monitoring screen for Claude Managed Agents that polls and follows the separate lines of work inside each session. She wants to measure how much traffic the screen generates, call by call.

Those calls go to the session thread endpoints of the Sessions API, and each has an OpenTelemetry span from the Anthropic SDK and the Claude API:

| Span | Endpoint |
| --- | --- |
| `anthropic.sessions.threads.list` | `GET /v1/sessions/{session_id}/threads` |
| `anthropic.sessions.threads.retrieve` | `GET /v1/sessions/{session_id}/threads/{thread_id}` |
| `anthropic.sessions.threads.archive` | `POST /v1/sessions/{session_id}/threads/{thread_id}/archive` |
| `anthropic.sessions.threads.events.list` | `GET /v1/sessions/{session_id}/threads/{thread_id}/events` |
| `anthropic.sessions.threads.events.stream` | `GET /v1/sessions/{session_id}/threads/{thread_id}/stream` |

Yuki counts spans whose names start with `anthropic.sessions.threads`. When she maps names to URLs, one row differs from its name: the thread stream's path ends in `/stream`, with no `/events` segment before it.